**How does an agent cancel a scheduled prompt? Does it pass the cron expression again? (TypeScript Agent SDK)**

It passes an ID, not the expression. `CronCreate`, the tool that schedules a prompt on a 5-field cron schedule, returns an ID for the job it creates. `CronDelete` deletes a scheduled cron job and takes that same ID as its only input, a required string named `id`:

```typescript
type CronDeleteInput = {
  id: string;
};
```

The input type has no field for the schedule or the prompt text. If you're tracing tool calls, match the `id` in a `CronDelete` call against the ID from an earlier `CronCreate` result to see which job is being removed.